A structural biologist has three years of questions about one enzyme spread over projects in a desktop program on his laptop, and he wants them in his online account. The program was the standalone Claude Science app, and Claude has a page for moving its work:

1. On the computer where he used the app, quit the app if it's open. Closing its window isn't enough.
2. Open claude.ai/move-claude-science and check that he is signed in to the Claude account and organization that should receive the work.
3. Follow the steps to choose the **orgs** folder inside the Claude Science folder.
4. Choose the projects to add and review what comes with them.

Adding work uploads a copy to his Claude account, and the originals stay where they are. On Team and Enterprise, an admin may need to allow adding first.